**My agent works in phases: research, then drafting. I'd like the history condensed right between the two, from my own code. Does the tool runner expose that?**

It does, in both the TypeScript and Ruby Claude SDKs. Condensing the history is called compaction, and the runner has a method that puts the timing in your hands instead of tying it to an automatic token threshold.

In TypeScript:

```typescript
runner.compactBeforeNextTurn();
```

In Ruby:

```ruby
runner.compact_before_next_turn
```

Here `runner` is the object returned by `client.beta.messages.toolRunner()` in TypeScript or `client.beta.messages.tool_runner` in Ruby. Call the method when your research phase ends. The old `compactionControl` and `compaction_control:` options aren't an alternative, because the SDK versions for API version `2026-10-21` remove them.